Kenji tests websites for a living, so he has opened Claude in several browsers on several computers. One of those machines went back to the office's equipment pool last week, and he needs to work out which login belongs to it.

The "Device and browser" field in Claude's Active sessions list answers this. For each session, meaning each place his account is logged in, the field names the browser and the operating system that were used, in a form like "Chrome on macOS." Kenji clicks his profile icon in the bottom-left corner, opens Settings > Account, and scrolls to Active sessions ("Where you're logged in" in the updated Settings layout). He then looks for the browser and operating system combination that matches the returned computer.